MSIX installs of Claude Desktop on Windows changed in v2.31226.1 (2026-10-09) for third-party deployments. Programs started through Git Bash in a session ended when the app updated, where previously they had stayed open. This version bundled Claude Code 2.1.295 and listed no user-facing changes under General, Code or Cowork.